**Briefing: memory, fenced text and tool execution in `commerce_common`**

*Scope.* This briefing covers the parts of `commerce_common` that deal with remembered facts, text the model takes in as data, and the running of tools. The package belongs to Anthropic's anthropics/commerce-agents repository, and both the shopping agent and the merchant agent use it.

*Memory.* The `MemoryStore` contract is defined in `memory.py`. That file also contains the write filter, the `validate_fact` function, extraction and `MemoryRuntime`. Anyone looking for the types will find `MemoryFact`, `MemoryCategory` and `ClockContext` in a separate module, `types.py`.

*Fenced text.* Text that the model reads as data is the job of `fencing.py`. Its `Fence` sanitizes that text and fences it. Chip hygiene is the module's other responsibility.

*Execution.* Memory is one of six concerns of `BaseToolExecutor` in `execution.py`; the other five are dispatch, the failure ladder, skills, presentation and delegates. A delegate is an isolated model task behind a tool, defined by `DelegateExtension` in `delegation.py`. Also in `execution.py` is `split_status`, which passes a call's `status` line on to the host.

*Testing.* A spy memory store is available in `testing.py`, alongside scripted stand-ins for the streaming and `create` client calls. They exist so that tests can run with no credentials. The package's own tests are run with this command:

```bash
pytest commerce-common/tests
```